**I never set `effort`, and I figure every current Claude model starts on `high`. Is that so for Opus 5.6 and Sonnet 5.6? A quick spec rundown would help too.**

Claude Opus 5.6 and Claude Sonnet 5.6 both default to `medium` on the Claude API. The `high` default applies to Claude Fable 5.1 and Claude Fable 5.2. The `effort` parameter steers adaptive thinking, in which the model chooses how much to think, and that mode is always on for both Opus 5.6 and Sonnet 5.6.

The two also share a 1M-token context window, 128K max output, and an October 2026 knowledge cutoff. They differ in price: Opus 5.6 costs $4 per million input tokens and $20 per million output tokens, while Sonnet 5.6 costs $2 and $10.